To get a prototype moving, the developer of a circuit-board testing service gave full permissions to the process that picks up agent work on the lab's own hardware. Now that process should hold only what its job requires.

On Claude Platform on AWS, the fit is `AnthropicSelfHostedEnvironmentAccess`, the narrowest managed IAM policy sufficient to run a self-hosted sandbox worker. It belongs on the principal, meaning the IAM identity, that the environment worker authenticates as. It grants six actions:

- `GetEnvironment`
- `ProcessEnvironmentWork`
- `GetSession`
- `UpdateSession`
- `GetSkill`
- `CallWithBearerToken`

`ProcessEnvironmentWork` authorizes polling for work at `GET /v1/environments/{id}/work/poll`, along with the `ack`, `heartbeat` and `stop` routes for a work item. The developer detaches `AnthropicFullAccess` from the worker's principal and attaches this policy. Like the other managed policies, it applies to `Resource: "*"`.